**Seeing a content brief become scheduled posts**

To show how a content brief ends up as a queue of scheduled social posts, Anthropic's small-business plugin uses a sample women's clothing boutique called Bloom & Thread. The walkthrough is written for two specific subscriptions: Marketing Hub Professional on the HubSpot side, and the Teams tier rather than Enterprise on the Canva side. It belongs to the plugin's canva-creator skill, lives in the anthropics/knowledge-work-plugins repository on GitHub, and carries the title "Retail Boutique Brief → Campaign".